An operations engineer launches long agent runs and wants to log which conversation each job belongs to as soon as it starts. Right now his log line appears only when the run finishes, because he takes the identifier from the final message.

The Claude Agent SDK exposes the session ID, which identifies a saved conversation history, earlier than that. It arrives on the init `SystemMessage`, before the result message. Its location depends on the SDK language. In TypeScript, the ID is a direct field on the init `SystemMessage`. In Python, it's nested inside `SystemMessage.data`, so code ported from TypeScript has to look one level deeper.

The ID remains readable at the end of the run as well, in the `session_id` field of the result message (`ResultMessage` in Python, `SDKResultMessage` in TypeScript). It is the value that resuming or forking the session requires.